Your code, your file paths, and the Bash commands run in a session are kinds of user data that Claude Code keeps out of its telemetry events. This holds while telemetry is on. Opting out altogether is a separate choice, made with an environment variable: either `DISABLE_TELEMETRY` with a non-empty value or `DO_NOT_TRACK` set to `1`, both of which turn off feature-flag fetching too.